Every Sunday evening, Priya deletes sale announcements and coupon offers from her inbox by hand. She is a nurse with long shifts, and by the next weekend the pile has grown back and is hiding messages that she needs to read.

Claude in Chrome can be used to clean up promotional emails, which is the chore that takes up her evening. Claude Academy lists an example for it under the title "Clean up promotional emails" and marks it as a 15-minute use case. To find it, Priya goes to academy.claude.com/use-cases, the Claude Academy page of practical examples, and looks under the heading "More ways to use Claude", where the Claude in Chrome use cases appear. The entry carries the label Claude in Chrome and the time 15 min.